**Q: Do I need a dev environment and an API key ready before starting "Tool use with the Messages API" on Claude Academy? Also, which language is it in?**

Not for the lessons themselves. The course's code uses the Python SDK, and some lessons also show JSON. Being able to read both is enough, because you write no code on the page.

An API key matters only when you want to try a technique yourself, and it comes from a Claude Console account. Computer use, which lets Claude operate a desktop app through your program, needs more: trying it also takes a desktop in a container and your own code to drive it. If you've never written the tool loop by hand, take Claude Platform 101 first.